**We already have an Anthropic workspace that wasn't created through Terraform. How do I get `anthropic_beta_workspace` to manage it rather than make a new one?**

Import it. The Anthropic Terraform provider supports importing an existing workspace into the `anthropic_beta_workspace` resource by its workspace ID, and the `terraform import` command does the job:

```shell
terraform import anthropic_beta_workspace.example_beta_workspace '<workspace_id>'
```

The first argument is the resource address in your configuration, and the second is the ID of the workspace.

Manage a workspace with either `anthropic_beta_workspace` or `anthropic_workspace`, not both. If it is already under `anthropic_workspace`, add a `removed` block with `lifecycle { destroy = false }` for the old address and an `import` block for the new one. Before Terraform 1.7, run `terraform state rm` on the old address and `terraform import` on the new one.